**Q: How do I extend Claude Commerce Agents with a new flow, some custom UI and our own branding?**

Each of those has its own mechanism in the anthropics/commerce-agents repository. A new flow is a directory containing a `SKILL.md` file, placed under either agent's `skills/` folder: `shopping-agent/skills/` or `merchant-agent/skills/`. Domain UI is a `PresentationExtension`, and the example verticals ship seven of them.

The agent's identity comes from three settings on either config: `brand_name`, `assistant_name` and `brand_voice`. Setting the brand name on the shopping config looks like this:

```python
from shopping_agent import ShoppingAgentConfig

config = ShoppingAgentConfig(brand_name="Your Store")
```